**Two of us are splitting a Claude Enterprise MCP tunnel rollout: I tune the stack, and a teammate handles connectivity. What falls under configuration, and what counts as network requirements?**

Your half, configuration, covers proxy settings and chart values. The tunnel stack is the group of containers that connects claude.ai to private Model Context Protocol (MCP) servers, and its own proxy, `mcp-proxy`, matches each request's hostname to a route.

Your teammate's half, network requirements, covers hostnames, ports, and forward proxy settings. The stack needs outbound connections, and it can reach Anthropic through an HTTP forward proxy. Note that the word "proxy" shows up on both sides: `mcp-proxy` is one of the parts of a typical install, while a forward proxy is an optional way out to Anthropic.